**So my manager wants slides showing how the companies in our market stack up against each other, and I'm honestly not sure where to begin. Does the Market Researcher plugin for Claude have anything for that?**

It does. What you're describing is a competitive landscape deck, and the Market Researcher plugin in the Claude marketplace includes a component called competitive-analysis, which is a framework for building them. The framework covers market positioning, competitor deep-dives (detailed looks at individual competitors), comparative analysis and strategic synthesis. The listing says competitive-analysis is meant for use when the user asks for a competitive landscape, which matches your manager's request.